`managed-agents-2026-04-01` is the required beta header for Claude Managed Agents. Beta headers give access to experimental features and new model capabilities before they become part of the standard API. Managed Agents is in beta on the Claude API and on Claude Platform on AWS, and this is the header value that it requires.